Owen helps older neighbors with their phones at a community center. One of them wants to close her Claude account from her phone, and Owen needs to be sure the deletion instructions match the app she has. Some visitors bring iPhones and others bring Android phones, so he wants the exact store name for each.

The listing name is the same on both. Claude for iOS appears on the App Store as Claude by Anthropic, and Claude for Android appears on Google Play as Claude by Anthropic.

Both apps let a user delete an account, though the taps differ by platform. Owen reminds his neighbor that deletion is permanent and that data she wants to keep should be exported on web or desktop first.